A laundry pickup service has good sample dialogues in its Claude chat prompt, yet the company's rules for talking to customers live only in a staff policy binder. Anthropic's customer support agent guide recommends adding those rules to the prompt as explicit dos and don'ts, alongside the examples. Brand guardrails and support policies are possible places to draw them from. In the guide's Python car insurance example, which uses Claude Opus 5.6, the rules sit in their own constant as a numbered list. It opens like this (the first two of five rules):

```python
ADDITIONAL_GUARDRAILS = """Please adhere to the following guardrails:
1. Only provide information about insurance types listed in our offerings.
2. If asked about an insurance type we don't offer, politely state
that we don't provide that service.
"""
```

The laundry developer can keep the opening line, replace the rules with the binder's, and join the constant with the rest of the prompt.